**Decision guide: Claude Console or Admin API for organization webhooks**

Organization webhook endpoints (beta, Claude API) are URLs where Anthropic sends events about your organization. You can manage them in two places.

**Use the Claude Console when** you hold the `admin` organization role and the endpoint is for encryption key events or customer-owned storage events. Go to platform.claude.com/settings/webhooks and open the **Organization** tab. Be ready to copy the signing secret, because the page reveals it once, at the moment you create the endpoint or replace the secret.

**Use the Admin API when** you want to script the work or register user profile event types. Note that `user_profile.enforcement_action_opened` and `user_profile.enforcement_action_resolved` can be registered even though Anthropic does not send them.

| Goal | Request |
| --- | --- |
| Create | `POST /v1/organizations/webhooks` |
| List | `GET /v1/organizations/webhooks` |
| Read one | `GET /v1/organizations/webhooks/{webhook_endpoint_id}` |
| Change `url`, `name`, `description`, `enabled_events`, or `state` | `POST /v1/organizations/webhooks/{webhook_endpoint_id}` |
| Remove | `DELETE /v1/organizations/webhooks/{webhook_endpoint_id}` |

Creation in the Python SDK returns the endpoint plus its `signing_secret`:

```python
import anthropic

client = anthropic.Anthropic()

endpoint = client.beta.organization.webhooks.create(
    url="https://example.com/anthropic-webhooks",
    name="Encryption keys",
    enabled_events=["external_key.failed", "external_key.recovered"],
)
```

Scripts that list endpoints should account for paging. A page holds at most 20 endpoints unless `limit` raises it, with 100 as the ceiling. When `has_more` comes back `true`, request the next page by sending the response's `last_id` as `after_id`. An organization that has registered nothing receives `{"data": [], "has_more": false}`.